`claude-opus-5-6` and `claude-opus-5-5-fast` are the two Microsoft Foundry deployments to choose between when migrating from Claude Opus 5.5. The first runs Claude Opus 5.6 at standard speed. The second is the existing Claude Opus 5.5 deployment that you keep if you need fast mode. The choice matters because on Microsoft Foundry the deployment sets the speed, instead of the `speed` field in the request.